Runtime Library, a setting under C/C++ → Code Generation in Visual Studio, takes a different value per build configuration in the template from the Zoom plugin's Meeting SDK Windows reference. For Debug the value is Multi-threaded Debug DLL (/MDd). For Release it is Multi-threaded DLL (/MD). The template applies to a C++ Console Application that uses the Zoom Meeting SDK on Windows.